**Q: Our Claude API code has sent `server-side-fallback-2026-06-01` with a list of fallback models for a while. A teammate wants to swap the list for `"default"`. One-line change?**

It takes two changes. The server-side `fallbacks` parameter, a beta feature that re-runs a refused request on another model, has two shapes:

- The array form, such as `fallbacks=[{"model": "claude-opus-4-8"}]`, accepts `server-side-fallback-2026-06-01` or `server-side-fallback-2026-07-01`.
- The scalar form, `fallbacks: "default"`, requires `server-side-fallback-2026-07-01`.

Your teammate therefore has to move the beta to the July value too. That value also covers the array form, as in this Python SDK call:

```python
response = client.beta.messages.create(
    model="claude-fable-5-2",
    max_tokens=16000,
    betas=["server-side-fallback-2026-07-01"],
    fallbacks=[{"model": "claude-opus-4-8"}],
    messages=[{"role": "user", "content": "..."}],
)
```

Copy the date carefully, because any other `server-side-fallback-*` value returns a 400 error.